A hobbyist is about to publish a small Model Context Protocol (MCP) server that transcodes audio in the background. It has no logins and no sessions, and it hands back output to whoever supplies a job's ID. He wonders whether users need to be told. SEP-1686 (Tasks, created 2025-10-20) says they do. A receiver, the side that runs a task, that implements no session or authentication binding SHOULD document the limitation clearly. The reason is that task results may then be accessible to any requestor able to guess the task ID. His project documentation should state plainly that tasks are not tied to a session or an authenticated identity. SEP-1686 is a historical record of the experimental `2025-11-25` tasks feature; the draft specification moves tasks into the `io.modelcontextprotocol/tasks` extension.